**Briefing: limits and caveats in the browser tools of Anthropic's beta Messages API**

Four browser features of the beta Messages API (`/v1/messages`) carry conditions that affect how inputs are built and results are read.

*Network logs cover a bounded period.* The `read_network` action lists requests one per line, with method, URL, status, MIME type and timing, and it accepts an optional `tab_id`. What it returns is the traffic recorded since the driver attached to the tab and since the previous read. When a tab predates the attach, an empty result is no evidence that the tab had no traffic.

*Element references expire and stay local.* A `BetaBrowserRefTarget` identifies a page element through a reference that an earlier `read_page` or `find` call returned. The reference is scoped to the tab where it was produced, and it goes stale once that page navigates or undergoes a major re-render.

*Zoom regions have a fixed size and frame.* The `zoom` action gives back a cropped, scaled-up screenshot of part of the viewport, which helps with small text, buttons or icons. Its `region` has both `minItems` and `maxItems` set to 4, written [x0, y0, x1, y1]. Those numbers are viewport pixels, the space that a full screenshot uses. The `tab_id` field may be omitted.

*Uploads depend on where the files are.* The `file_upload` action, which sets a file-input element, can name files in two ways. The `paths` array lists locations on the filesystem of the browser executor. In a deployment where that executor cannot read the caller's filesystem, the `document_ids` array refers to files that the harness has staged. An empty array is not valid for either field, since each has a minimum of 1 item.